A backend developer at a property management firm splits long leases into pieces, summarizes every piece with Claude, and merges the results. He has one model name hard-coded everywhere and wonders whether both stages must share it. They need not. The meta-summarization example (summarizing chunks, then merging their summaries) in the Claude Cookbook guide "Summarization with Claude" (August 7, 2024) uses Haiku, `claude-haiku-5-5`, for the interim chunk summaries and Sonnet, `claude-sonnet-5-5`, for the final combined summary. In Python, `guided_sublease_summary` is the guide's function that summarizes one piece of text, and `final_summary_prompt` holds the joined chunk summaries with the instructions for merging them:

```python
chunk_summaries = [
    guided_sublease_summary(chunk, model="claude-haiku-5-5", max_tokens=max_tokens)
    for chunk in chunks
]

response = client.messages.create(
    model="claude-sonnet-5-5",
    max_tokens=max_tokens,
    system="You are a legal expert that summarizes notes on one document.",
    messages=[{"role": "user", "content": final_summary_prompt}],
    stop_sequences=["</summary>"],
)
```